A camping-gear rental shop has a storefront for Oregon and another for New South Wales. Its developer is filling in two environment files and has a blank line in each where the AWS region belongs.

Claude on Amazon Bedrock's `bedrock-runtime` endpoint uses a prefix on the model ID to pick a regional endpoint (CRIS), and each prefix is named for a geography. The region must be one that the prefix covers:

- `us.` covers `us-west-2`, so the American file pairs `us-west-2` with an ID such as `us.anthropic.claude-opus-4-6-v1` (Claude Opus 4.6).
- `au.`, the prefix for Australia, covers `ap-southeast-2`, so the Australian file uses that region.

Before choosing `au.`, he confirms that his model takes it, because prefixes differ by model. Outside AWS GovCloud, regional routing adds a 10 percent premium over global endpoints on Claude 4.5 and later models.